Whether a trading strategy made with Claude becomes visible to the public depends, in the case of one Hyperliquid plugin, on the user's own decision to share it. Until then nothing is public, and whatever the user creates remains in that user's workspace. This is the claim made in the Claude marketplace listing for Keel, the plugin for building and backtesting Hyperliquid perpetual futures strategies, and the workspace in question is the user's Keel workspace.